The text of Claude's answer, after tools have done their work, sits in the `content` of the final message, in blocks whose `type` is `"text"`, under `block.text`. In the Anthropic TypeScript SDK, that final message is obtained by awaiting the beta tool runner, `client.beta.messages.toolRunner`. Here `calculateSumTool` stands for a tool already built with `betaTool()`.

```typescript
import Anthropic from "@anthropic-ai/sdk";

const client = new Anthropic();

const finalMessage = await client.beta.messages.toolRunner({
  model: "claude-opus-5-6",
  max_tokens: 1024,
  tools: [calculateSumTool],
  messages: [{ role: "user", content: "What's 15 + 27?" }]
});

for (const block of finalMessage.content) {
  if (block.type === "text") console.log(block.text);
}
```